**Q: My Rust job submits a batch to Claude and keeps everything in memory until it finishes. I figured that's a few minutes at most. Anything wrong with that plan?**

A few minutes is not a safe upper bound: a batch in the Claude Message Batches API can take up to 24 hours. Save the batch ID as soon as `create` returns. In the Rust SDK it is `batch.id`:

```rust
let batches = client.messages().batches();
let mut batch = batches.create(requests).await?;
println!("Created {}", batch.id); // store this ID
```

The `retrieve`, `results` and `cancel` calls all take that ID. If it exists only in a local variable and your process exits during a long wait, you lose the value those calls need, so write it somewhere that outlives the process.